**Where do I find the real price of Claude Pro for my country?**

*A blog post quoted one figure and a coworker abroad told me another. Who's right?*

Possibly both, since monthly pricing for the Claude Pro plan varies by region. For the current price where you live, visit claude.ai/upgrade or check your mobile app store. Trust those over an older blog post, because price and plans are subject to change at Anthropic's discretion. When you compare numbers, remember that some regions include applicable taxes in the displayed Pro price and others add tax at checkout.